**Q: Which calls make the tool runner stop saving a turn for me? I maintain C#, Java and PHP clients.**

After a turn with tool calls, the Claude SDK tool runner (beta) normally appends the assistant message and tool results to its history. Calling one of these setters inside the loop makes it skip that append for the current turn:

| SDK | Setters that skip the append |
|---|---|
| C# | `SetParams()`, `PushMessages()` |
| Java | `setNextParams()` |
| PHP | `setMessagesParams()`, `pushMessages()` |

Once you call one, keeping the conversation valid is your job. If the turn should count, add the assistant message and a tool result yourself. Call the setters only under a condition, so the loop can still exit when no tool calls remain, and set an iteration limit such as `maxIterations`.